Two kinds of element chart are handled by one tool in the Claude marketplace plugin Litigation Legal: patent claim charts (infringement, invalidity, or review) and civil element charts covering any cause of action or defense. Gap detection and a pin cite in each cell are part of what the listing describes, whether the chart is being built or reviewed. The tool's name is claim-chart.